**A developer asks:** Where does my app actually set the audience for a SPIFFE token meant for the Claude API? I figured the issuer stamps it on automatically.

**Answer:** The caller chooses it. The SPIFFE Workload API requires whoever fetches a JWT-SVID (the signed JWT form of a SPIFFE identity) to supply `aud` at fetch time, so the setting lives on the workload side. For Anthropic's Workload Identity Federation, the value is `https://api.anthropic.com`, and it goes in one of two places depending on how you fetch:

- With spiffe-helper, put it in the `jwt_audience` setting.
- With a direct Workload API call, pass it in `FetchJWTSVID`.

Use the same string in the `audience` matcher of your Anthropic federation rule.